**What happens to an unanswered dangerous `rm` prompt in Claude Code**

Unattended Claude Code sessions in auto mode or under `--dangerously-skip-permissions` do not stall indefinitely on a dangerous `rm` command. After 2 minutes with no reply to the prompt, the command is denied, a rewrite hint accompanies the denial, and the session carries on. Version 2.1.281 introduced this on September 23, 2026. To switch the 2-minute limit off, set `CLAUDE_CODE_DISABLE_DANGEROUS_RM_TIMEOUT=1`.